**Two Jobs in the `mcp-tunnel` namespace and how each is cleared**

A cluster install of a Claude Enterprise MCP tunnel involves a setup Job and a certificate renewal Job. Argo CD users follow the Helm instructions wherever Argo CD has none of its own, and an install with a different name uses that name instead of `mcp-tunnel`. Research preview tunnels need release 3.0.0 or later.

**The setup Job.** When an Argo CD sync fails at setup, first correct the error shown by `kubectl -n mcp-tunnel logs job/mcp-tunnel-setup`, running setup again if the fix calls for it. Then delete the Job, its log and the other leftovers:

```bash
kubectl delete job,sa,role,rolebinding,netpol -n mcp-tunnel \
  --field-selector metadata.name=mcp-tunnel-setup
```

An object that survives needs its `argocd.argoproj.io/hook-finalizer` finalizer removed, for example with `kubectl edit`. Start a new sync, and sync once more if it fails immediately with the first sync's message.

**The renewal Job.** For a server certificate that the setup component issued, you create a one-off Job from the CronJob and delete it after reading its log:

```bash
kubectl -n mcp-tunnel create job renew-now --from=cronjob/mcp-tunnel-cert-renew
kubectl -n mcp-tunnel wait --for=condition=complete job/renew-now --timeout=120s
kubectl -n mcp-tunnel logs job/renew-now
kubectl -n mcp-tunnel delete job renew-now
```

**Where they meet.** A renewal log containing `run init first` or `setup did not finish the change to a new CA` sends you back to setup. If the setup component created the certificate authority (CA), run setup with a new token. If you created the CA, setup needs no token. Run the renewal again afterward; it skips when setup issued a new certificate.